Subscription Manager, state ID `subscription_manager`, tracks recurring subscriptions and costs in the UI State and Components Specification, a design spec for the email agent demo in anthropics/claude-agent-sdk-demos. Its listener, `billing-email-listener.ts`, detects billing emails. It has three actions: `unsubscribe.ts` marks a subscription as cancelled, `update-subscription-cost.ts` updates the cost, and `add-subscription.ts` adds a subscription manually. The TypeScript template begins with an empty list and zero totals:

```typescript
initialState: {
  subscriptions: [],
  totalMonthly: 0,
  totalYearly: 0
}
```